What belongs in the name of a trial? A first-time principal investigator has written only the drug's name at the top of her draft and suspects it is too little. Anthropic's clinical-trial-protocol skill, in the anthropics/healthcare repository, spells out the Title row of the Synopsis, the summary table that opens the protocol. The full title includes the study type, for example "A Randomized, Double-Blind, Placebo-Controlled", and then the phase, which is "Phase 2" or "Phase 3" for a drug; a device study may omit it or use "Pivotal". It also names the intervention, the indication and the population, as in "in Adults with [Condition]". A separate Short Title row holds a brief version of 50 characters or less. The version row reads "Version 1.0 Draft" with the current date.